**Q: Our boards aren't all diagrams. Half the time I need a written document or a proper table on the Miro canvas. Can Claude Code produce those too?**

It can, through the Miro plugin for Claude Code, which connects Claude Code directly to your Miro boards. Two of the plugin's custom skills cover these cases. The `/miro-doc` skill writes documents on the Miro canvas, so the text ends up on the board itself. The `/miro-table` skill builds structured tables. Use `/miro-doc` when the result should be a written document and `/miro-table` when the information belongs in a table. Both are separate from `/miro-diagram`, the plugin's skill for creating and updating diagrams.